A Bundle Target in the beta Claude Tag API (part of the Claude API) records one Bundle attached to one Slack channel or workspace. It has four fields. `type` is `"slack_channel"` or `"slack_workspace"`, `id` identifies the Bundle Target, and `created_at` is the date-time the Bundle was attached. The fourth depends on the type: `slack_channel_id`, which starts with `slch_` and is the channel object's `id` rather than Slack's `channel_id`, or `slack_workspace_id`, which starts with `slws_`.